Tools and Skills are two distinct fields in the Claude Console's builder for Claude Managed Agents, which is in beta. Tools extends an agent's capabilities with a pre-built agent toolset and with MCP tools. Skills draws on the organization's library, from which a developer attaches Anthropic skills or custom skills. A toolset is therefore chosen in one field and a skill is attached in the other.